The quickest route, suggests a developer at a regional newspaper, is to copy the company-wide signing key into the cluster, since it already exists. The cluster will host the connection between claude.ai and the newsroom's archive search server.

Don't do that with an MCP tunnel in Claude Enterprise. Under the **Your own CA** option, you create the certificate authority (CA), and its key lives in the deployment. On Kubernetes, anyone able to read the namespace's Secrets can read that key, and on Docker Compose the same holds for anyone able to read `data/`. A company CA placed there would be exposed to all of those readers, so it stays out. Make a new, empty directory and create a CA in it that serves this one tunnel only. An Owner then helps you add that CA to the tunnel.